`limit` and `page` control pagination on Get Project Usage, the beta Claude API endpoint `GET /v1/organizations/analytics/projects` (Claude Enterprise plan, `read:analytics` scope). `limit` sets how many results come back per page, from 1 to 1000, with 100 as the default. `page` is an opaque cursor copied from the `next_page` field of a previous response, not a page number.

```
GET /v1/organizations/analytics/projects?limit=500&page={next_page}
```